**Which Claude Tag credentials can be created by API?**

An OAuth sign-in cannot be added to a Claude Tag bundle from code: a person adds, changes or deletes it in claude.ai, and the API can only list it. Four kinds of secret can be created programmatically. They are a key or token in a header (`bearer`), a username and password (`basic`), a Google Cloud service account (`gcp_service_account_key`), and a private key for the OAuth 2.0 JWT bearer flow (`oauth2_jwt_bearer`). Any other type is read-only too. In the beta Claude Tag API (Claude Enterprise plan), the chosen value goes in `auth.type`, next to its fields in `auth`.